Mei teaches secondary-school physics and wrote a small script to draft handouts through the Anthropic API. Her first request asked "What is quantum computing?" and the answer was good. Her second request contained only the words "Write another sentence". What came back had nothing to do with quantum computing, and she assumed the script was broken.

The script sent exactly what she told it to send. The Anthropic API treats each request as independent and stores no earlier messages, so Claude received a three-word instruction with no topic attached. With no memory of the quantum computing discussion, it has no idea what the follow-up refers to and writes a sentence about something random. The fix is to put the original question, Claude's answer and "Write another sentence" together in the second request.